**Claude Tag: "and stopped after retrying. Mention me to continue."**

The ending "and stopped after retrying. Mention me to continue." appears on Claude Tag's "I hit repeated API server errors" message in Slack in two cases: the automatic retries have run out, or the session isn't a thread session. In this form the message promises no automatic retry. The user resumes the work by mentioning `@Claude` in the same thread.